Part 2 of the `/regulatory-legal:cold-start-interview` skill, in the regulatory-legal plugin of Anthropic's claude-for-legal GitHub repository, is titled "Materiality (the key question)" and is budgeted at 3-4 minutes. It sets the user's materiality threshold, the filter that decides whether a new regulatory development appears immediately, in the weekly digest, or not at all. Two components read that threshold: the `/regulatory-legal:reg-feed-watcher` skill and the `reg-change-monitor` agent. The skill warns about getting it wrong: "Wrong calibration here = noisy digests you stop reading."